The Keel plugin for Claude, which builds and backtests Hyperliquid crypto perpetual futures strategies, includes three library tools and three tools named for live monitoring, sharing and the app:

```
keel_library_list
keel_library_get
keel_library_fork
keel_live_monitor
keel_share_create
keel_open_in_app
```

Its Claude marketplace listing says that users can start from a verified strategy in the Keel library, share a result by link, and see how the strategies they run in Keel are doing.